**Cookbook: two recipes for placing Claude API work inside a Java trace**

Both recipes connect Claude API spans to the OpenTelemetry traces that a Java application produces. A span records one piece of work, and the active (current) span is the one that new work attaches to.

**Shared preparation.** Register OpenTelemetry globally with a tracer provider and a propagator, the component that carries trace context. The propagator must be named because OpenTelemetry for Java, when assembled in code, registers none. Here `tracerProvider` is an `SdkTracerProvider` that has already been built.

```java
OpenTelemetrySdk.builder()
    .setTracerProvider(tracerProvider)
    .setPropagators(ContextPropagators.create(W3CTraceContextPropagator.getInstance()))
    .buildAndRegisterGlobal();
```

**Recipe 1: the call uses the Anthropic Java SDK.** Start a span with the application's `tracer`, make it current, and place the SDK call in the `try` block. The call could be sending a session event, for example.

```java
Span span = tracer.spanBuilder("summarize_issues").startSpan();
try (Scope scope = span.makeCurrent()) {
    // Anthropic SDK call, such as sending a session event
} finally {
    span.end();
}
```

The resulting trace has `summarize_issues` on the outside, the SDK span under it, and the API span under the SDK span. Making the call inside the application's span is what produces that nesting.

**Recipe 2: the call uses raw HTTP or another client.** Without the SDK, the application writes the active span's trace context into the request headers on its own. With `requestBuilder` as the `HttpRequest.Builder` for the Claude API request:

```java
W3CTraceContextPropagator.getInstance()
    .inject(Context.current(), requestBuilder, HttpRequest.Builder::header);
```

That injection links the API spans to the application's trace.